A film-production scheduling agent edits its list of tools as a shoot progresses and operates a desktop calendar program by clicking and typing. Its developer is estimating the work of moving from Claude Fable 5.1 to Claude Fable 5.2.

Two migration steps were named on November 9, 2026, for Claude Fable 5.2 and Claude Mythos 5.2 alike.

First, before switching, check whether the code changes `system`, `tools`, or earlier messages. The reason was the prefix check: with `prefix_mismatch_behavior` unset, a request that failed it got a 400 error on every account. The scheduler's changing tool list falls under this review.

Second, replace `computer_20251124`, the earlier tool for operating a computer, with the computer use toolset. On these two models the earlier tool returned a 400 error everywhere except Amazon Bedrock. A scheduler that calls the Claude API directly needs the replacement.